**Product breakdowns and margins for an online store**

Margin figures require cost data from QuickBooks or from an uploaded cost file, because Shopify usually holds no COGS (cost of goods sold). For anything grouped by product, though, Shopify is rated the best option, with its orders, refunds, fulfillment status, variant performance and revenue at the SKU level. Both points are made in the report-builder skill, part of Anthropic's small-business plugin.